# Worked example: two cart widgets elect the newer copy

Suppose Claude calls an MCP App's `show_cart` tool twice in one conversation, mounting widget A and then widget B. The widgets are written in TypeScript with `@modelcontextprotocol/ext-apps` and use supersession, where the older copy disables itself. For illustration, the server stamped A's result with `createdAt` 5000 and `seq` 1, and B's with `createdAt` 9000 and `seq` 2.

After `await app.connect()`, each widget determines its identity from the host context, generating a UUID if the host supplies no ID. The key itself comes from the `toolresult` event, with `createdAt` stored as `orderKey`.

```ts
const instanceId = app.getHostContext()?.toolInfo?.id ?? crypto.randomUUID();
const channel = new BroadcastChannel("my-app-cart-supersede");

function announce() {
  channel.postMessage({ type: "hello", instanceId, orderKey, seq });
  channel.postMessage({ type: "born", instanceId, orderKey, seq });
}
```

B receives its key and announces, sending `hello` first and `born` second. A hears the `hello` and responds with its own `born`. A then compares: 9000 exceeds 5000, so B is younger and A is superseded. B compares in the other direction, finds 5000 smaller than its own value, and stays live.

Had both results carried `createdAt` 5000, `seq` would decide, and 2 beats 1. If either widget lacked a `seq`, or both had the same one, the instance IDs would be compared as strings and the greater would count as younger.

A's render function now shows the outcome on the widget's `card`, `badge` and `addButton` elements:

```ts
function render() {
  card.classList.toggle("superseded", superseded);
  badge.textContent = superseded ? "Superseded" : "Live";
  addButton.disabled = superseded;
}
```

Its button is disabled and its badge reads "Superseded". The render function should also show a banner that sends the user to the newest instance, B.